A hobbyist who has never contributed to open source has an idea for the Claude Cookbooks but cannot tell whether she is reading one of the submission requirements correctly. She is tempted to send her work in with a thin explanation and see what happens.

The pull request template of the GitHub repository anthropics/claude-cookbooks advises a different order. Its closing note warns: "Pull requests that do not follow these guidelines or lack sufficient detail may be closed." The reason it gives is that this helps maintain high-quality, useful cookbooks for the community.

The same note says what to do when in doubt. A contributor who is unsure about any requirement should open an issue to discuss it before submitting a PR, short for pull request. She opens an issue in the repository, asks her question there, and holds her pull request until the requirement has been discussed.